An IT administrator at a logistics firm, Sofia, has a Claude-based assistant that works well on a developer's laptop. Her plan for launch is to switch it on for everyone on Monday and watch her inbox for complaints.

A fuller checklist appeared in the Claude Cookbook guide "Retrieval augmented generation" (July 2, 2024), where a reference answer in its evaluation listed seven rollout recommendations:

1. Implement retry logic for error handling.
2. Conduct thorough staging and testing.
3. Run load testing.
4. Set up error handling and logging.
5. Follow a gradual rollout process.
6. Provide documentation and training.
7. Put monitoring and alerting in place.

Against that list, Sofia's plan has clear gaps. A gradual rollout replaces the all-at-once Monday switch, monitoring and alerting replace waiting for complaint emails, and staging and load testing come before any employee depends on the assistant.